**`organization_id` is marked optional on the plugin marketplace lookup, so I can always skip it, right?**

That depends on the key. A key with no organization of its own must always pass the `organization_id` query parameter when it calls the Get Plugin Marketplace endpoint of the Claude API's Plugins API, which is available to Claude Enterprise organizations only. For such a key, every request takes this form:

```
GET /v1/organizations/plugin_marketplaces/{marketplace_id}?organization_id={organization_id}
```

The value is either the organization's UUID or its ID with the `org_` prefix, and anything in another format returns a 400. The parameter is optional only for keys that do have their own organization.